**Q: Our project rules live in CLAUDE.md, but my Claude Code skill with `context: fork` and `agent: Explore` ignores them. Don't all agents read CLAUDE.md?**

Not these. Claude Code's built-in Explore and Plan agents start without CLAUDE.md and without git status, which keeps their context small. A forked skill that uses `agent: Explore` begins with just two things: the SKILL.md content, which serves as its task, and the agent's own system prompt. None of your CLAUDE.md files are loaded.

Put everything the task needs directly in the SKILL.md, including whichever project rules matter for the job. The subagent doesn't see your conversation history either, so anything you explained in chat also has to be written into the skill.